**Our Claude Tag Bundle has a repo on read-only access. I assumed that putting it in `repositories` would upgrade it to write. Got a 400 instead.**

A one-list update can't raise access. In the Claude Tag API (beta, Claude Enterprise organizations only), a Bundle has two repository lists: `repositories` for write access and `read_only_repositories` for read-only access. If you send `repositories` alone and an added entry covers a repository that's read-only in the Bundle, the API answers with status `400` and the code `repository_read_only`.

Choose by what you intended. To grant write access, send both lists, `repositories` and `read_only_repositories`, in the update. To leave the repository read-only, look at `error.details.repositories`, which lists each offending entry, and drop those entries from your request.